Nothing is failing in a grant-finding service for small museums, yet its usage report looks lopsided: a few broad searches cost far more than dozens of routine ones. The developer suspects a bug.

The pattern appears without one, because spend concentrates in the hardest tasks even when every task succeeds. On a 20-problem run of the WideSearch benchmark measured by Anthropic, two problems carried 43% of the spend, while the cheapest half accounted for only 10%.

Claude Platform's multimodel strategies, architectures that bring in a second model, exist for this tail. They spend frontier intelligence on the hardest tasks without paying frontier rates for the rest. Anthropic measured a second model in two shapes, an advisor and an orchestrator. The developer ranks his searches by cost to find the tail, then compares candidate models on those searches rather than on a typical one.